**Worked example: three predictions that should come out badly**

Suppose a team has a shortlist of designed binders against a human receptor domain and runs the binder-gauntlet skill from Anthropic's anthropics/life-sciences repository. Three of the skill's checks depend on predictions where a low score is the hoped-for result.

**Checking the pipeline (A3).** Claude prepares negative controls: scrambles of several designs that preserve amino-acid composition, a well-folded unrelated protein of similar size, and a decoy target, meaning an unrelated protein of the receptor domain's fold class against which the designs are folded. For positives it takes a natural partner or known binder from a deposited complex, if one exists, and an engineered high-affinity variant if public. All go through the same protocol as the designs. If one design lands among the negatives in the score distributions, that design fails A3.

**Checking the wrong partners (A6).** Assuming sequences are available or can be staged, Claude co-folds each design with the receptor's closest human paralogs, same-family domains and 1–2 unrelated same-fold decoys, wanting low confidence. Suppose a design also co-folds confidently with the mouse or cynomolgus ortholog. That is reported as usually desirable, since animal models need cross-reactivity. The write-up states that co-folding confidence discriminates on-target from off-target only roughly.

**Breaking the interface on purpose (A7).** For the top designs, Claude proposes a knockout of 2–3 hotspot residues, or charge reversals, at the designed interface and re-predicts. Confidence and pose are expected to collapse, and the lab receives a named binding-dead mutant for each lead. A single alanine substitution is a poor choice here because such changes rarely shift co-folding scores. The result must not be presented as a ΔΔG scan, which would require Rosetta or FoldX.